**Verifying a repair before switching delivery back on**

After moving her tracing backend to new servers, site reliability engineer Ingrid still has her organization's telemetry destination turned off. Her workaround idea is to turn it on briefly, watch what happens, and turn it off again if things go badly.

She can skip that. The Claude API's Test a Telemetry Destination endpoint (beta) works on a disabled destination too. Ingrid sends `POST /v1/organizations/telemetry_destinations/{destination_id}/test` with the destination's `tdst_` ID, and one span named `anthropic.test` goes to the destination with its registered headers.

The test does not change the destination's `state`, so it remains disabled afterward. Ingrid checks `result.type` in the body: `success` shows that the destination answered with a 2xx status, while `failure` comes with the reason in `error`. The HTTP status is 200 in either case.